`--expected-spawn-seconds <sec>` tells the Claude Code self-hosted orchestrator, which starts runners on demand, the expected p99 time from receiving a spawn request to the runner registering. That time includes any wait for capacity on your platform. The default is `120`, and the server enforces a range of 10 to 3600. The orchestrator sends the value on every poll as the server-side lease. If no runner registers before it elapses, the session is re-offered with a fresh order ID. All replicas must share the value. Self-hosted environments are in public beta on Team and Enterprise plans.

```bash
claude self-hosted-runner orchestrator --hooks-dir ./hooks --expected-spawn-seconds 300
```